**Q: My Claude Code plugin ships executables in `bin/`. Do I still need to avoid `--strict` when I validate it?**

You don't need to avoid it for that reason. Claude Code 2.1.346, released on December 11, 2026, changed `claude plugin validate` to report files in a plugin's `bin/` folder as a note. Earlier they were reported as a warning, and `--strict` failed on them. After the change, the files still get mentioned in the output, but `--strict` no longer fails because of them. If validation with `--strict` still stops on your `bin/` files, run `claude --version` and check whether your installed version is older than 2.1.346.